"We get notified when the agent pauses, so why do some requests sit unanswered?" asks an engineer on a fleet maintenance platform. Her service looks up vehicle service records for the agent, and it acts only on incoming notifications from Anthropic.

The sessions are Claude Managed Agents sessions created with async tools (`async_tools={"type": "enabled"}`), which allow the agent to keep working while tool calls run. Such a session remains `running` while any other work can proceed. A call may therefore be waiting on her service without a `session.status_idled` webhook ever being sent for it.

Webhooks alone can't drive this client. It needs one of two additions: keep an event stream open on the session, or also list the events of sessions whose status is `running`. Either way the service sees the tool-use events and can answer each call it finds, without waiting for an idle.